A developer at a concert ticketing company needs an assistant that copes with seats reserved for a limited time, sold-out shows, and fans passing tickets to friends. Venue managers also want help tracking sales and adjusting prices without disturbing fees.

The entertainment example in Claude for commerce is the place to begin. Claude for commerce is an open-source blueprint with a shopping agent for customers and a merchant agent for operators, and this example runs a storefront and a merchant portal over fictional data.

On the storefront side, it has timed holds, waitlists, transfers, a venue map, and all-in fee disclosures. In the merchant portal, it has event pacing, hold releases that add real capacity, and fee-preserving price moves. As with every write the merchant agent proposes, a price move is staged and applies only after a person approves it outside the conversation.

The reference code to fork is at https://github.com/anthropics/commerce-agents.